The payroll crunch flag in the cash-flow-snapshot skill (Anthropic's small-business plugin) sets the payroll amount against low-band cash on hand just before payday. That cash figure is the opening balance plus inflows minus outflows, taken at the low end of the confidence range. The skill's example reads: "Payroll (USD 22,000) hits April 15. Opening balance USD 31,000 on April 1, plus inflows, minus outflows, puts low-band cash on hand April 14 at USD 19,200. Shortfall risk: USD 2,800." The flag needs a sourced opening balance.